When a test for Anthropic's official C# SDK captures headers from a real socket, they come through comma-folded onto a single line. This matters for code that shapes requests, where the meaningful check is on precisely what goes over the wire: the body and the headers. Test fixtures should also avoid locking in request shapes that the actual Claude API would turn down. This advice comes from `CLAUDE.md` in the `anthropic-sdk-csharp` repository.